Every Monday morning, the lone backend developer of a library-loan reminder service opens a scratch project, pastes in client setup code and runs it once, just to check what exists in the team's Claude Platform account. The throwaway program gets deleted afterward and rewritten the following week.

Anthropic's command-line tool for Claude Platform, the `ant` CLI, makes that scratch project unnecessary. It exposes every API resource as a subcommand, so whichever resource the developer needs to work with can be reached from the terminal without writing a program first. Coverage is not limited to a handful of popular resources. The CLI quickstart on platform.claude.com walks through installation, authentication, the command structure and sending a first request, which is the sequence to follow before the next Monday check.